**Where the Claude Tag result review policy is set**

*Our owner set the result review policy for the whole organization, so I assumed it applies identically in every workspace and channel. Is that safe to assume?*

Not entirely. The setting is `delegation_result_policy`, which controls whether members review results before Claude posts them for Claude Tag tasks that use a member's personal connectors. Owners set it for the whole organization, on the organization-level agent. However, a value stored earlier on a workspace's agent or a channel's agent can still apply in that workspace or channel. The policy takes effect only on the Enterprise plan. In the Claude API's compliance feed (`GET /v1/compliance/activities`), the field appears on `ccr_agent_created` activities for Claude Code agents as "choice", "review" or "direct", and it is omitted when the agent has no value of its own.